# Review: a plan for switching Claude Tag off in shared channels

An admin proposes this plan for a Slack Enterprise Grid:

```text
1. #ext-vendor (Slack Connect): add a blocked channel pattern matching its name
2. #all-regions (shared across our Grid workspaces): turn off the channel's enable switch
3. Keep Respond in all channels off; #all-ops (also Grid-shared) keeps its own switch on
```

**Step 1: works, with a caveat.** In a Slack Connect channel, which is shared with another company, a name that matches one of the **Blocked channel patterns** keeps Claude from answering, except in some Enterprise Grid setups. Check whether that exception applies here. Claude also stays out when the **Enable Claude Tag** switch covering the channel is off or when the scope's version is **Legacy (disabled)**. It posts no notice in any of these cases.

**Step 2: change it.** In a channel shared across Grid workspaces, neither a workspace's or channel's enable switch nor a blocked pattern reliably stops Claude for everyone. Restrict who can use Claude, run `/remove @Claude` in the channel, or turn off the enable switch at the top of the **General** tab under **Claude's access > Channels > Slack**. That last option stops Claude answering new mentions from any workspace, whatever the local switches say. Already-joined threads and routines can keep running, and Claude also stops in your other channels, except in workspaces and channels whose own switch is on.

**Step 3: won't do what's intended.** In a Grid-shared channel whose workspaces all belong to one Claude organization, a mention can get a notice saying Claude is off while **Respond in all channels** is off. The channel's or workspace's own switch being on doesn't prevent that.